**Null session metadata when fetching a remote transcript**

A client that fetches a remote session's messages from the Claude Compliance API will not find the user's email address, the user who started the session, the project ID or the Slack details in that response. Those values, `user.email_address`, `started_by_user`, `claude_project_id` and `slack`, are null on every call to the messages endpoint. They belong to the metadata object named `session`, which is returned next to the entries in `data` and the page token in `next_page` as one of the response's three top-level fields.